`ensureAuthorized(req, res, next)` is a middleware function in the in-client OAuth example of the partner-built Zoom plugin (anthropics/knowledge-work-plugins, `zoom-apps-sdk` skill) that auto-refreshes tokens. It compares the session's `expires_at` timestamp with the current time plus 300000 milliseconds. If the token expires within those 5 minutes, it awaits `refreshTokens(req)`, the example's helper that sends the refresh token to `https://zoom.us/oauth/token` and stores new tokens in the session. It then calls `next()`.

```javascript
async function ensureAuthorized(req, res, next) {
  if (!req.session.tokens) {
    return res.status(401).json({ error: 'Not authorized' });
  }

  // Refresh if expiring within 5 minutes
  if (req.session.tokens.expires_at < Date.now() + 300000) {
    try {
      await refreshTokens(req);
    } catch (error) {
      return res.status(401).json({ error: 'Token refresh failed' });
    }
  }

  next();
}
```